Windows Subsystem for Linux (WSL) sessions in Claude Desktop on third-party (3P) become blocked on a Windows device once an administrator creates the Claude Code managed settings file, `managed-settings.json`, there. The block lasts until the administrator allows the sessions in machine policy (`HKLM`), using an app-behavior key that belongs to Claude Desktop: `disableWslSessions`, set to `false`. One limit remains afterward. The key that the administrator put in the Windows file does not reach the permitted WSL sessions, because by default that file doesn't apply inside WSL.